Two colleagues in a developmental biology lab each need to merge single-cell RNA datasets. One has cells already annotated by type from earlier work, and the other has no annotations at all. They ask whether the same model fits both jobs. The quick decision tree in the scvi-tools skill, part of Anthropic's bio-research plugin, gives them different answers, because it chooses the model for integrating scRNA-seq data by whether cell type labels exist.

With labels available, the tree points to scANVI, the model the skill lists for label transfer and semi-supervised integration. The steps are in `references/label_transfer.md`. Without labels, the tree points to scVI, which the skill lists for unsupervised integration, differential expression and imputation, and the file to read is `references/scrna_integration.md`. The annotated dataset therefore goes to scANVI and the unannotated one to scVI.